**I've worked through the whole checklist for 403 `user_profile_not_billable` and found nothing wrong. Who do I escalate to, and with what?**

Go to Anthropic support, or to your Anthropic account team if you have one, and give them the request ID of a refused request. In linked billing (Claude Platform OAuth, beta), which charges Claude API requests to a customer's organization, the last possible cause of this error is something only Anthropic can see. It applies when the customer shows as **Linked** and your request is correct. The ID is in the `request-id` response header on `/v1/messages` and in `x-request-id` on `/v1/chat/completions`. Asking the customer to link the same organization again won't fix this cause.